Not every service account can stand behind every Workload Identity Federation rule on Claude Platform. A rule that grants Admin API access (`org:admin`) needs a target account holding the `admin` role. So does a rule for reading flagged messages through the Safety Cases API (`flagged_messages:read`). An account with the other possible role, `developer`, qualifies for neither. The service account field that decides which scopes a rule can grant is `organization_role`.